**Q: Beginner here. My tool is my own code and it only fetches web pages, so its results are trustworthy, right? I'm using async tools in Claude Managed Agents.**

**A:** Your code may be sound, but the page that it fetches was written by someone else. In Managed Agents with async tools (beta, header `managed-agents-2026-04-01`), treat tool output as untrusted. A result can carry text from outside your control, such as a fetched page, a ticket, or an email, and the script that made the call can pass that text to the agent. An attacker who can influence the text might try to redirect the agent, which is called indirect prompt injection. Don't rely on the agent's reading of a result to hold back a risky step.